**Autocomplete in Claude Code shell mode**

Shell mode in Claude Code, entered with the `!` prefix, offers two kinds of autocomplete. History-based autocomplete completes a partial command from previous `!` commands in the current project when you press `Tab`. Live file path autocomplete appears when you type a token containing a forward slash, such as `./src/` or `~/`. It shows a dropdown of matching files and directories, and `Tab` accepts a match. Windows users type forward slashes here as well.